Before any clinical note is read, the user's request has to become a list of fields, and Claude is told to get the user's confirmation of that list first. A field needs a description phrased the way the note would put it (`desc`), may ask for assertion classification (`finding: true`), and may carry a validation rule (`check`), an open-ended object with a `kind` such as `terminology`, `range`, `date`, `pattern` or `enum` plus parameters. Together they form `{desc, finding?, check?}`, the schema field format of clinical-note-extract, a skill in Anthropic's anthropics/healthcare repository.